An operations director at a furniture manufacturer, who is not a lawyer, runs a patent check on a new hinge mechanism and wants to know what document she will end up with and where it goes.

The fto-triage skill in Anthropic's ip-legal plugin (claude-for-legal repository), which takes a first look at patents that might block a product, writes a triage memo to the matter folder or the practice outputs folder. It applies a work-product header according to the user's role.

The memo ends with recommended next steps and a willfulness note, which warns that knowledge of specific patents factors into willfulness if the company proceeds without further counsel review. When the role is non-lawyer, as hers is, the memo also ends with the non-lawyer gate, and the output is framed as research to take to counsel.